# How to control which Claude Desktop on 3P version your devices run

These steps are for IT teams that distribute builds of Claude Desktop on third-party (3P), the app configured with an inference provider such as Microsoft Foundry.

**1. Stop the app's own updater.** By default the app checks Anthropic's update feed and downloads new builds. Set the managed-configuration key `disableAutoUpdates` to `true` (the default is `false`) and it never checks for or downloads updates, which makes your team responsible for redistributing new builds. Automatic plugin updates in local Code sessions stop too, unless a user sets Claude Code's `FORCE_AUTOUPDATE_PLUGINS` variable.

**2. Handle apt separately on Linux.** Installing the standard `claude-desktop` package adds Anthropic's apt repository. From then on `apt upgrade`, and unattended upgrades where they're turned on, install new versions from `downloads.claude.ai` regardless of `disableAutoUpdates`. Before installing the package, put this line in `/etc/default/claude-desktop`, creating the file if it's missing:

```
CLAUDE_DESKTOP_ADD_REPO=false
```

**3. Clean up Linux devices that already have the package.** Add the same line, then delete `claude-desktop.list` and `claude-desktop-updates.sources` from `/etc/apt/sources.list.d/` if they exist. The offline package for Linux adds no repository, but one left behind by an earlier standard package has to be removed.

**4. Expect other traffic to `downloads.claude.ai`.** The app fetches the signed model catalog, which labels the model picker, from that host at launch and then every 5 to 15 minutes, including on devices installed with the offline installer. The app runs without the catalog: while it's unreachable, sessions still start, and the picker keeps the names and effort options that the app last fetched or shipped with.